**Q: Our app asks a human to approve before retrying a refused Claude request on another model. Approval often takes ten minutes or so. Does that hurt the fallback credit?**

It removes the discount. Fallback credit (beta on Claude Platform, header value `fallback-credit-2026-07-01`) gives a refusal a token that stays valid for 5 minutes. A retry inside that window has its previously cached tokens billed at the fallback model's cache read price. At ten minutes the token has already expired, and the retry pays the cache write price for those tokens. No later adjustment fixes this, because a retry served at the normal price is never credited afterward. If you want the savings, the approval step and the retry together have to finish within 5 minutes of the refusal.